Hannah Glaser, Applied AI Applications Manager at Carta Healthcare, described how the company uses feedback from its clinical abstractors, the specialists who turn patient records into registry-ready data. "Our clinical abstractors regularly hand us long explanations of how a specific data point works in practice," she said in an Anthropic article of April 8, 2026. Her team puts that feedback directly in the prompts for Lighthouse, the company's Claude-powered platform, instead of spending weeks translating it into data science models and custom code.